An API key for a shipment-tracking service was replaced yesterday, but the sync plan for a furniture store's Claude Managed Agents project shows no difference. The developer also wonders whether an unused credential container can be cleaned out casually.

`ant apply` (Anthropic's `ant` CLI, 2.18.0 or later) manages vaults, which hold credentials, as containers only. The vault file creates and renames the vault, and it carries just `display_name` and optional metadata:

```yaml
# vaults/team.yaml
display_name: Shipping tools
```

Credentials are added separately, with `ant beta:vaults:credentials create` or an SDK. `ant apply` never reads or diffs them, which explains the empty plan.

Cleanup deserves care. Removing a vault with `--prune` archives it, and archiving purges its secrets. A coding agent running the command for a user never adds `--prune` on its own.